`research-start`, a skill in Anthropic's legal-clinic plugin for law school clinics, gives Claude a short sequence of instructions. Claude first loads the clinic's jurisdiction (its state) and practice areas from this file:

```
~/.claude/plugins/config/claude-for-legal/legal-clinic/CLAUDE.md
```

It is then told to frame the issue specifically and build the research roadmap. If the student has uploaded existing research, Claude is to synthesize it and identify the gaps. The result goes out under a prominent "leads not authorities" header.